The Zoom Clips transfer endpoints appear with admin-level scopes only in the Zoom plugin's granular OAuth scopes reference, `granular-scopes.md`, in Anthropic's knowledge-work-plugins repository. There are two of them. `clips:write:transfer_owner:admin` belongs to the endpoint that transfers clip ownership, and `clips:read:transfer_task_status:admin` belongs to the endpoint that checks the status of a transfer task. Neither is listed in a form without the `:admin` suffix.